# Troubleshooting: Claude Code startup when server-managed settings can't be fetched

**Applies to:** Claude for Teams and Claude for Enterprise organizations that deliver Claude Code configuration through server-managed settings, the policy that Claude Code fetches from Anthropic's servers and caches locally.

**Symptom: the API is down and Claude Code works normally.**
This is expected when the cached settings haven't expired. Claude Code applies the cached copy, with some exceptions.

**Symptom: the API is down and the session won't start.**
Check the state of the cache. If the cached settings are expired or missing, a session that uses a saved Team or Enterprise claude.ai login usually can't start.

**Symptom: the session started during the outage, but organization policy isn't in effect.**
With an expired or absent cache, a session that does manage to start can run without server-managed settings. It stays that way until a fetch succeeds.

**Symptom: the CLI exits at startup although a cached copy exists.**
Two configurations cause this. One is `forceRemoteSettingsRefresh: true`. The other is signing in through a Claude apps gateway, the self-hosted service that delivers managed settings in place of `api.anthropic.com`. In both cases the CLI refuses to fall back to the cache. The `claude auth` subcommands are exempt from this exit.

**Symptom: someone changed or removed the cache file.**
Removing the cached settings file puts Claude Code into first-launch behavior. Editing it is different: the altered file can take effect at startup, apart from the values that Claude Code holds back until the server has confirmed the payload.